# Code review: counting output tokens from the wrong message

**Context.** A Python client reads the stream of the Claude Agent SDK server from the Claude Cookbook notebook "Hosting your agent" (May 22, 2026). Each `data:` payload has been parsed into a dictionary in `messages`.

**Submitted code**

```python
output_tokens = sum(
    m["usage"]["output_tokens"]
    for m in messages
    if m["type"] == "AssistantMessage"
)
```

**What is right.** Filtering on `type` is correct, because that field names the SDK message kind. The lookup also succeeds: an `AssistantMessage`, which carries the agent's reply, has `usage` along with `content` (a list of blocks, the reply being in a block's `text`), `model`, `parent_tool_use_id` and `error`.

**What is wrong.** The number can't be trusted as the run's total. In the notebook's request after a container restart, on `claude-sonnet-4-6`, the streamed `AssistantMessage` showed `output_tokens` of 0 even though it held a full summary. The `ResultMessage`, the run's closing summary sent just before `event: done`, reported 447 output tokens and also the run's `total_cost_usd`. The submitted code would have logged zero.

**Requested change**

```python
result = next(m for m in messages if m["type"] == "ResultMessage")
output_tokens = result["usage"]["output_tokens"]
cost = result["total_cost_usd"]
searches = result["usage"]["server_tool_use"]["web_search_requests"]
```

**Optional additions.** The same `usage` object offers more to log: `input_tokens`, `cache_creation_input_tokens`, `cache_read_input_tokens`, `service_tier`, `inference_geo`, `iterations` and `speed`. Two entries are nested objects. `server_tool_use` holds `web_search_requests` and `web_fetch_requests`, and `cache_creation` holds `ephemeral_1h_input_tokens` and `ephemeral_5m_input_tokens`.